This validation error from the Claude Messages API means a cache breakpoint was attached to a one-turn instruction:

```text
messages.3.content.0: cache_control is not permitted on a turn-scoped system message (clear_at: 'next_user_message')
```

Move the breakpoint to the last block of the preceding user turn. Similar rejections occur for `output_config`, `tool_addition` and `tool_removal`. All four stem from the text-only rule for turn-scoped system messages, the `role: "system"` entries marked `clear_at: "next_user_message"`, which select models accept under the `mid-conversation-system-clear-at-2026-08-21` beta header.